Noisy evaluations of an outcome in Claude Managed Agents (beta) can come from loose wording such as "The data looks good." The grader, which checks the agent's artifact, scores every criterion separately from the others, so each line needs to be gradeable. Replacing the loose line with "The CSV contains a price column with numeric values" gives the outcome's rubric the explicit structure it should have.